A help desk technician named Tomás gets a ticket from a data analyst: Claude Desktop on her Windows PC won't connect to the team's remote machine, and it shows "Ask your IT team to fix the configured SSH program". He was about to reinstall Git and hope.

The analyst's PC uses a per-user OpenSSH client, meaning that `sshClientPath` names an SSH program under her `AppData\Local` folder, a setup available with Claude Desktop 4.4212.0 or later. The card itself holds the diagnosis. Tomás asks her to select **View details** and read him the `Claude needs:` line.

Some cards have no `Claude needs:` line, and then the `ssh:` line is the one to read. If it shows `%LOCALAPPDATA%`, Claude Desktop rejected the configured value. If it shows a path without that variable, she has no `.exe` file at that path.